**Reviewing our architecture notes, I found tool use marked as "beta, Claude API only." Should that line be updated?**

Both halves of that line are outdated. Tool use left beta on May 30, 2024, and the change covered the Claude API, Amazon Bedrock, and Vertex AI. From that date, no beta header was required for tool use on any of the three platforms. An accurate replacement for your notes would read: "Tool use: out of beta since May 30, 2024, on the Claude API, Amazon Bedrock, and Vertex AI; no beta header required." That announcement was about tool use itself and did not describe the status of individual tools released later.